**Minimal and simple slash commands**

The "Minimal Command" in the plugin-dev frontmatter reference shows that a Claude Code slash command needs no frontmatter, the optional YAML metadata at the top of the file. The whole file can be a prompt:

```markdown
Review this code for common issues and suggest improvements.
```

The "Simple Command" is one step up. It keeps the same prompt and adds only a `description` field between `---` lines:

```markdown
---
description: Review code for issues
---

Review this code for common issues and suggest improvements.
```